**How to install the Claude Code extension in VS Code**

These steps add the Claude Code extension to VS Code and get you to a working chat panel. Before starting, confirm that you run VS Code 1.94.0 or later and that you have a Claude plan that includes Claude Code, or a Claude Console account if you pay for API usage.

1. **Reach the extension's page.** Either route works:
   - Open the install link for VS Code:

     ```
     vscode:extension/anthropic.claude-code
     ```
   - Go to the editor's Extensions view and search for "Claude Code".
2. **Install it.** On the page that the link opens, click **Install**.
3. **Open Claude Code.** Open any file and click the Claude icon, an orange starburst at the top right of the editor. This opens the chat panel, the pane where you talk to Claude, which the extension places beside the files you are working on.
4. **Sign in.** Installing is followed by signing in. If the panel shows a sign-in screen, click **Claude.ai subscription** for a Claude plan or **Anthropic Console** if you pay for API usage, then finish in your browser.

After sign-in, type a question in the prompt box at the bottom of the chat panel and press `Enter`.